**Q: I want to speed up my Claude API app, but I have no test set to tell me whether the answers got worse. What now?**

Build an eval, meaning a repeatable check of answer quality on your tasks. The `claude-api` skill has a command for projects that lack one:

```
/claude-api build-eval
```

You need it because a latency change counts as a win only when the eval shows quality held and a measurement shows the wait fell. That applies to every lever, caching and streaming included. You can still time changes before the eval exists, but they remain proposals, and their timings should carry the label "quality not checked". Once the eval is in place, run it against each change alongside your timing.